Six groups structure the controls of a data-oriented playground: source/tables comes first, followed by columns/fields, then filters, grouping, ordering and finally limits. A playground here means a self-contained HTML file in which a user changes controls, sees a live preview and copies out a prompt. The six-part grouping comes from the layout of the data-explorer template, which belongs to the playground skill of the Playground plugin for Claude Code.